**`status: "running"` tool results on a message thread**

`status: "running"` on a `tool_result` block belongs to async tools, which Claude API message threads (beta) support only in some cases. A continue request, meaning a turn that sends just the new messages with `previous_message_id`, can return a 404 error when it sends such a block. The same can happen when it sends a later block for a call of that kind. The 404 is possible in these cases, not certain.